Code written to read usage and cost for a Claude Console organization carries over to a Claude Enterprise organization, since endpoints, parameters and response fields are common to both. Chargeback by project is an Enterprise scenario: there, token usage and cost can be split by claude.ai project and by project tag. The interface that provides this is the Usage and Cost Analytics API, which is in beta; the credential sent still depends on the organization type.